# Reading one thread of a Managed Agents session on Amazon Bedrock

A session in the Managed Agents beta of the Claude API can be followed thread by thread. On Amazon Bedrock, the endpoint for this is Stream Session Thread Events:

```
GET /anthropic/v1/sessions/{session_id}/threads/{thread_id}/stream
```

The response is a stream of server-sent events, and it covers a single thread within the session.

## Addressing the thread

Two path parameters identify what to stream, and both are strings. `session_id` is the unique identifier of the session that owns the thread. `thread_id` is the ID of the thread whose events the caller wants.

## What arrives

Every event on the stream has the type `BetaManagedAgentsStreamBedrockSessionThreadEvents`. This is a union, meaning that each event is one of several possible shapes, and it has 39 members. Three of them are:

- `BetaManagedAgentsBedrockUserMessageEvent`
- `BetaManagedAgentsBedrockUserInterruptEvent`
- `BetaManagedAgentsBedrockUserToolConfirmationEvent`

These three all have `User` in their names, and the documented sample event is a `user.message`, so the stream includes events from the user side of the thread and is not limited to agent output.

## One result, two possible event types

Built-in tool calls need particular care. The result of such a call can be delivered as a `user.tool_result` event, or it can be delivered as an `agent.tool_result` event. A client that watches for only one of the two names can miss results, so any consumer of the Bedrock thread stream has to handle both.